A `compaction` block whose `content` is `null` holds no summary and must not be used to start a new message thread in the Claude API. With beta threshold compaction (the `compact_20260112` edit), the API ignores such a block without raising an error, and the resulting thread contains none of the earlier conversation. The `compact-2026-09-04` beta header changes this outcome: with it, the same request returns a 400 error. Check `content` before sending the create request for the new thread.